The work itself decides how much goes into a reusable playbook for Claude Cowork. One process may be fully served by written instructions in a lone `SKILL.md` file. Another may call for a folder of brand assets as well, while a third needs instructions, assets (raw materials), references (examples of good work) and scripts (code for repeatable steps) together. Including what is needed and leaving out the rest is the rule, and any of these combinations is a valid skill.